**Can I skip the temp file for GitHub's JWT? Some of our services are in Java, if that matters.**

It matters. With Workload Identity Federation on GitHub Actions, the Anthropic SDK needs a GitHub identity token to exchange for a Claude API access token. One route is a file whose path you set in `ANTHROPIC_IDENTITY_TOKEN_FILE`. The alternative is handing the SDK a token provider that requests the token straight from `ACTIONS_ID_TOKEN_REQUEST_URL`, the endpoint that the runner exposes and that stays valid for the full job. Java is the exception: that provider option isn't available there. Your Java jobs should stay on the file path, and if they run past the Anthropic token's lifetime, rerun the fetch step periodically or loop it in the background.